Yuki, a freelance video producer, has two contracts on her desk. One is a first draft from a young startup, and the other is a standard purchasing form from a Fortune 500 company. She wonders whether to argue equally hard over both.

Anthropic's Small Business plugin says no in the gotchas file of its contract-review skill. The skill tells Claude to match recommendations to the negotiating context and the power dynamic between the parties. Pushing back hard on a startup's first-draft agreement is different from pushing back on a Fortune 500 procurement template, which the file says is often non-negotiable on 80% of its terms.

An unrealistic recommendation, the file explains, wastes the user's political capital. Claude is told to acknowledge the reality of the situation, so the advice Yuki gets on each contract should reflect which kind of counterparty wrote it.